Print jobs at a commercial print shop are tracked in a queue service that has no public address. To let an agent report job status, a developer has been exporting the queue to a spreadsheet every hour and pasting rows into prompts.

Claude Managed Agents (beta) has a direct route. Declare the status lookup as a custom tool, meaning a tool that your own code executes, and let the worker of a self-hosted sandbox execute it. The lookup then runs inside the shop's sandbox and can call the queue service from there.

The sandbox's configuration also sets the limit. The tool reaches the internal services, credentials and network egress configured for that sandbox, and nothing more. If the queue service is not among the things the sandbox can reach, the tool cannot reach it either, so the developer has to configure that access first.